A recipe-planning assistant works on its opening turn and then fails with a 400 error on every follow-up. Its request builder fills one template for all turns, and the developer tried blanking the instructions and tool list by setting them to `null` after turn one.

The assistant uses message threads, a beta Claude API feature (header `message-threads-2026-08-12`) in which a create request stores the conversation and continue requests add new messages. In a thread, `system` and `tools` are create-only fields. They belong on the request with `"thread": {"type": "create"}`, along with any `cache_control` breakpoints placed on them, and the thread keeps those values.

Including either field on a continue request returns a 400 error, and `null` counts as including it. The fix is to drop both keys entirely from the body whenever `thread` has `"type": "continue"`.